A price-comparison agent starts without complaint and reads `shop.example.com` fine, but the retailer's home page at `example.com` never yields anything. With no error at startup, the developer suspects the retailer's site.

The configuration is the cause. This Claude Managed Agents (beta) setup has `example.com` in the `web_fetch` tool's `allowed_domains`, while the `limited` environment's `allowed_hosts` holds only `*.example.com`. At session creation, a check compares the two lists and counts `example.com` as falling within `*.example.com`, so the session is created.

When the tool runs, the wildcard matches subdomains only, and nothing comes back from `example.com` itself. Passing the creation check therefore does not prove that the bare domain is reachable. The developer lists both `example.com` and `*.example.com` in `allowed_hosts` if every subdomain is needed, or otherwise names exact hosts such as `example.com` and `shop.example.com`.